# Review: SSH keys proposed for a Claude Desktop on 3P rollout

An administrator proposes these managed-configuration values for Code sessions on Windows devices. They would go in the MDM profile only, and the organization also uses the Admin Console.

```
sshTransport:  auto
sshClientPath: %LOCALAPPDATA%\tools\ssh.exe
```

**Comment 1: the path form is not available here.** A Windows `sshClientPath` may start with `%LOCALAPPDATA%\` under `sshTransport` set to `system-openssh`, and device management must supply it as a plain string. Admin Console organizations cannot use such a path, so this rollout needs an ordinary absolute path.

**Comment 2: confirm who can write to the location.** Anyone able to replace the program can see SSH passwords and get around both `sshClientPath` and `sshHostAllowlist`, the list of hosts where SSH sessions are allowed. Pick a path that users cannot write to.

**Comment 3: limit the delivery.** `sshClientPath` (since 1.46388.1) names the only `ssh` the app will run. If the file is absent, SSH sessions fail, so send the key only to devices that have the program. Without the key, the first `ssh` on the user's PATH is used.

**Comment 4: `auto` does not give a single engine.** `sshTransport` (since 1.52386.0) takes `auto`, `system-openssh` or `builtin`. `auto` normally selects OpenSSH, yet Windows devices keep the built-in SSH library for hosts they already reached with it. Use one of the two explicit values for uniform behavior.

**Comment 5: MDM alone is not enough.** The Admin Console, like a bootstrap server, overrides device management's `sshTransport` even when it omits the key. Set it in every place where settings are managed, and add `sshClientPath` to the console too.